Every download fails. That is what Hamid, a graduate student in hydrology, sees when Claude tries to install packages and clone a GitHub repository during a Cowork task on his laptop. His Wi-Fi is working.

The likely cause is the main network switch for Cowork's shell commands, which run in a virtual machine. When **Use the internet while making files** is off on an individual plan, those commands can reach only `anthropic.com` and `claude.com` hosts. The same limit applies on Team and Enterprise plans when the admin has **Allow network egress** off, so package registries and `github.com` are out of reach.

Hamid has an individual plan, so he opens **Settings > Capabilities** and turns the switch on. If his plan shows **Allowed websites** (the Free plan doesn't), he clicks **Manage** and sets **Which sites to allow** to **Standard download sites only**. A Team or Enterprise member would ask the admin.